Task 5 (Report Assembly) of the initiating-coverage skill, in Anthropic's anthropics/financial-services repository, has a table of word counts for the sections of its equity research report, and it flags two of those sections as critical. Projection Assumptions must contain at least 2,000 words and has a target of 3,000. Scenario Analysis must contain at least 1,500 words and has a target of 2,000. No other row of the table carries the critical mark.